**While assigning CVP access in Claude Enterprise I hit a step called "Choose who changes to Custom." What is it asking, and can I just move everyone?**

Claude Enterprise gives Cyber Verification Program (CVP) access only to people whose role type is "Custom." That step asks you, as Owner or Primary Owner, to select which people should get access and so change to that role type. Anyone who isn't on "Custom" won't get CVP.

Choose deliberately. Once people are on "Custom," they have only what their custom roles give them. Select the people who should have the CVP tier, and check beforehand that their custom roles include whatever else they need for their work.